At a manufacturing company, an analyst's budget dashboard stores monthly Claude Enterprise costs. She pulls November 2026 again after the holidays, and the total is higher than the figure she saved weeks ago. Her manager asks whether the company was billed extra.

The difference doesn't come from new charges. As of December 22, 2026, Claude Enterprise cost and usage reports, available through the Usage and Cost Analytics API and the Claude Enterprise Analytics API, show some costs during the month instead of after the month closes. Because of this timing change, totals for November and December 2026 can be higher than in reports that were saved earlier. The fix is to request both months again and replace the saved rows with the fresh ones. Replacing is the right operation here, so her dashboard job should overwrite the stored November and December data.